A school-timetable explainer is moving from a single VM into a Kubernetes cluster. It fetches its identity token in code, and its configuration still holds the address that worked on the old machine.

The application calls the Claude API through Workload Identity Federation with Idira Secure Workload Access (SWA). Its SPIFFE client library finds the SWA Agent through `SPIFFE_ENDPOINT_SOCKET`, and the value depends on the platform. On VMs and bare metal it is `unix:///run/swa-agent/api.sock`. In Kubernetes it changes to:

```bash
export SPIFFE_ENDPOINT_SOCKET="unix:///tmp/swa-agent/public/api.sock"
```

The pod also needs a `hostPath` volume that mounts `/tmp/swa-agent/public` at the same path in the application container. On either platform, limit which processes can reach the socket. The agent issues the JWT-SVID, the short-lived token carrying the workload's SPIFFE ID, and any process that can fetch it can call the Claude API as that workload.